A Model Context Protocol (MCP) Specification Enhancement Proposal (SEP) can reach review without a working group approving it separately, but only on an uncommon path. On that path one designated Core Maintainer represents the Core Maintainers and consults the working groups relevant to the proposal. An outside author should not count on it, since the Core Maintainers generally decline to sponsor SEPs and the typical case is a proposal originating with the Core Maintainers themselves. The path is called Core Maintainer sponsorship.